**`server.connect(new StdioServerTransport())` serves only 2025-era clients**

`server.connect(new StdioServerTransport())` is the manual way to wire a TypeScript Model Context Protocol (MCP) server to stdio. The code still compiles, so the build gives no sign of its limit: a server started like this serves only 2025-era clients, the ones that open with the `initialize` handshake. To answer 2026-07-28 clients too, pass a factory that returns an `McpServer` to the SDK's `serveStdio` function, which serves both kinds of client.